Describing a PDF, a 3D model or a set of generated images in words falls short when the user wants to see the thing itself. What serves that user is a real viewer placed in the conversation, where they can pan, zoom and rotate. With the Model Context Protocol (MCP), a server supplies the viewer as an interactive HTML interface that the host shows inside the chat. The extension for this is MCP Apps, and host support for it varies by client.